**Fixed set of values for a field, Ruby SDK?**

*Claude structured outputs, Ruby. Field should be one of a few known values, not free text. How?*

Use `Anthropic::EnumOf`. In the Anthropic Ruby SDK it defines an enum field, one whose values are constrained to the list that you give in brackets, as in `Anthropic::EnumOf[:a, :b]`. It takes the type position in a field declaration of your `Anthropic::BaseModel` subclass, the class that describes the output shape:

```ruby
class Review < Anthropic::BaseModel
  required :sentiment, Anthropic::EnumOf[:positive, :negative]
end
```

Here `sentiment` is limited to the two listed values, written as symbols. To have the Claude API use this model, pass the class to `client.messages.create` with `output_config: { format: Review }`.